When a customer returns to an auto repair shop's estimate assistant after the parts arrive, the app starts a brand-new conversation and pastes in the old transcript from its own database.

That copying is unnecessary with Claude Managed Agents (beta). Sessions persist between interactions, and an idle one picks up again when it receives an ordinary `user.message` event. The app stores the session ID with the repair ticket and later sends to that ID. In Python:

```python
client.beta.sessions.events.send(
    stored_session_id,
    events=[
        {
            "type": "user.message",
            "content": [
                {"type": "text", "text": "The parts arrived. Update the estimate."},
            ],
        },
    ],
)
```

The conversation history remains until you delete the session. Files in the session's sandbox are preserved for only 30 days after the sandbox is created. No event resumes a session paused at its budget; that takes changing the budget to a value above the consumed list cost, or removing it.